**Q: I have a leftover vault from some experimenting and just want to remove it from my terminal. I've got my Anthropic API key. What's the command?**

Put the vault's ID (it begins with `vlt_`) in `VAULT_ID` and your key in `ANTHROPIC_API_KEY`, then call the Claude API's beta Delete a Vault endpoint with curl:

```bash
curl https://api.anthropic.com/v1/vaults/$VAULT_ID \
    -X DELETE \
    -H 'anthropic-version: 2026-10-21' \
    -H 'anthropic-beta: managed-agents-2026-04-01' \
    -H "Authorization: Bearer $ANTHROPIC_API_KEY"
```

The key travels as a bearer token in the `Authorization` header. A successful deletion returns HTTP 200 with a JSON confirmation whose `type` is `"vault_deleted"` and whose `vault_id` is the vault you removed. Claude Platform on AWS and Google Cloud (Anthropic managed) use different URLs and credentials.